`client.Beta.Messages.NewToolRunner` creates the beta tool runner in the Claude API's Go SDK. Its first argument is a slice of `anthropic.BetaTool`. Its second is `anthropic.BetaToolRunnerParams`, which holds the request fields in `BetaMessageNewParams`. `runner.RunToCompletion(ctx)` then gives back the final message and an error. Below, `searchDocuments` is a runnable tool defined earlier.

```go
runner := client.Beta.Messages.NewToolRunner(
	[]anthropic.BetaTool{searchDocuments},
	anthropic.BetaToolRunnerParams{
		BetaMessageNewParams: anthropic.BetaMessageNewParams{
			Model:     anthropic.ModelClaudeOpus5_6,
			MaxTokens: 1024,
			Messages: []anthropic.BetaMessageParam{
				anthropic.NewBetaUserMessage(anthropic.NewBetaTextBlock(
					"Search for information about the climate of San Francisco",
				)),
			},
		},
	},
)
finalMessage, err := runner.RunToCompletion(ctx)
```